**For simple actions like clicking, can my driver just return nothing? And what if I want to pass along a remark?**

Both work. In the browser toolset (beta, Python and TypeScript SDKs), members outside the screenshot, `navigate`, tab and string-returning groups return either nothing or one line of text. `left_click` is an example. Claude always reads a short confirmation from the SDK, such as `Clicked.`. When you return a line, it follows that confirmation in a text block of its own. Take care with what the line says, because the SDK doesn't hide local paths in it. A remark that mentions where a file sits on your machine reaches Claude with the path intact.